A property manager already has an agent that summarizes maintenance requests when asked. Now he wants it to run by itself at seven each weekday and needs to know what the request must contain.

He creates a scheduled deployment in Claude Managed Agents, which starts sessions on a cron schedule. The call is `POST /v1/deployments`, with these fields:

```
name:           "morning-maintenance-summary"
agent:          <agent id, or a pinned version>
environment_id: <environment id>
schedule:       {type: "cron", expression: "0 7 * * 1-5", timezone: "Europe/Berlin"}
initial_events: [ ... ]
```

The `initial_events` start each run's work, so they must include at least one `user.message` or `user.define_outcome`. Deployments are more permissive here than sessions in one respect: a deployment's `initial_events` also accept a `system.message`, which a session's `initial_events` do not.